Three programs at an amateur soccer league share one old secret that belongs to nobody. A cloud job writes match recaps, the webmaster runs a roster cleaner on her desktop, and a small server drafts parent emails. She hopes that a single substitute can cover all three.

On Claude Platform, that ownerless secret is a legacy workspace key, and the right replacement depends on where each piece of code runs:

* **The recap job**, a workload with an identity provider, should use Workload Identity Federation, which needs no long-lived key.
* **The roster cleaner**, which she runs on her own computer, should use CLI sign-in.
* **The email server**, which fits neither case, counts as other code and should use a personal or service account key.

Because the email server runs unattended, a service account key suits it. A personal key would stop working if she left the organization.